List Skills, Get Skill, List Versions and Get Version are the four read operations of the Claude Platform Skills API. All of them use `GET`, and each has its own path:

```http
GET /v1/skills                            # List Skills
GET /v1/skills/{id}                       # Get Skill
GET /v1/skills/{id}/versions              # List Versions
GET /v1/skills/{id}/versions/{version}    # Get Version
```

The two list operations cover collections, of skills and of one skill's versions. The two get operations each fetch one item, either a skill or a version.